`organization_installation_preference_inherited` switches to `true` on an organization-owned plugin once its organization-wide installation setting is deleted through the Claude Enterprise Plugins API. The request that causes this is `DELETE /v1/organizations/plugins/{plugin_id}/installation_settings/organization`. From then on the plugin uses its marketplace's default installation setting, and it tracks that default when the default changes later. Any settings that individual groups hold on the plugin stay exactly as they were.